Responsibility for a self-hosted queue in Claude Managed Agents (beta) is split between two parties. Picking up items and keeping them alive is a loop run by the worker helpers, and you leave its endpoints alone. Observing the queue and ending sessions falls to your monitoring or operations tooling. A dashboard that shows queue state calls `GET /v1/environments/{environment_id}/work/stats`, and a tool that ends one session calls `POST /v1/environments/{environment_id}/work/{work_id}/stop`.